The value of the `anthropic_cookbook` metadata tag, set on Managed Agents in Claude Cookbooks notebooks, is `claude-cookbooks/` followed by the notebook filename in kebab-case (words joined by hyphens). The file `data_analyst_agent.ipynb` becomes `data-analyst-agent`. The contributing guide says to use lowercase letters, digits and hyphens only. A value in any other shape is ignored for attribution, and no error warns the author.

```python
metadata={"anthropic_cookbook": "claude-cookbooks/data-analyst-agent"}
```